After an hour of discussing a kitchen renovation with Claude, a building contractor has a long chat and no clear record. Somewhere in it he settled on a cabinet supplier, noticed that the plumbing might delay the tiling, and left the question of the worktop material unanswered. He wants these points organized rather than buried in scrolling text.

The xTiles plugin in the Claude marketplace addresses this. According to its listing, it can turn any conversation into "a living xTiles project: next move, decisions, risks, and open questions, always up to date." Those four categories match what he needs: the supplier is a decision, the plumbing delay is a risk, the worktop is an open question, and whatever he must do first is the next move.

He installs the plugin through the "Add to Claude" link at claude.com/marketplace/plugins/xtiles.